**What does a tool execution error look like on the wire?**

*My `get_weather` tool calls an outside service that sometimes returns HTTP 500. Where exactly does the exception text go when I answer Claude's tool call?*

Place the message in the `content` field of the `tool_result` block and add `"is_error": true`. On the Claude API, the full user message looks like this:

```json
{
  "role": "user",
  "content": [
    {
      "type": "tool_result",
      "tool_use_id": "toolu_01A09q90qw90lq917835lq9",
      "content": "ConnectionError: the weather service API is not available (HTTP 500)",
      "is_error": true
    }
  ]
}
```

The `tool_use_id` value is the `id` of the `tool_use` block that requested the call. With this result in hand, Claude can either call the tool once more or explain to the user that the weather service is unavailable and suggest trying later.